A network engineer at a pharmacy chain is listing which Claude features can still reach outside domains. The company is on Claude Enterprise and has just applied the setting for organizations that handle protected health information under a Business Associate Agreement (BAA) with Anthropic. He expects outbound access to be closed automatically.

That depends on what an Owner did earlier. Applying the unified HIPAA configuration turns network egress, meaning outbound network access, off unless an Owner accepted its terms and that acceptance is on record. He should work with an Owner to look at **Allow network egress** at **Organization settings > Capabilities** (claude.ai/admin-settings/capabilities). If it stayed on, they review the rows under it, then change the ones no longer wanted or turn it off. Claude Code sessions in personal environments use those rows, and so does code execution in chat and Cowork. The BAA doesn't cover data that leaves cloud sessions through network access.